The search skill of Anthropic's enterprise-search plugin tells Claude to respect the user's filter syntax and apply it appropriately per source. The skill lists five explicit filters that a query can contain: `from:`, `in:`, `after:`, `before:` and `type:`. Applying them per source means translating them for each tool. In chat, for instance, `from:` maps to sender and `in:` maps to channel or room.